# Decision guide: changing Claude plans during the Holiday 2026 promotion

Claude's Holiday 2026 usage promotion (December 21, 2026 to January 3, 2027) has separate rules for its doubled usage, its one-time limit reset and its extra guest passes. A plan change can affect each differently. The cutoff mentioned below is December 21, 2026 at 10am PT.

**Subscribing to Pro, Max or Ultra during the offer.** You get the doubled usage if your personal account existed before the cutoff, including through the App Store or Google Play. It may take a few minutes to show, and Anthropic may close the offer to new subscribers early. You don't get the reset, which is reserved for plans started before the cutoff.

**Joining a Team or seat-based Enterprise organization.** The organization must have been created before the cutoff. A seat added afterward has no reset.

**Switching among Pro, Max and Ultra.** The offer stays with you, but moving to a smaller plan makes the reset unusable.

**Moving to or from Team.** A move to Team after the cutoff may cost you the offer, and a move in either direction may cost you the reset.

**Upgrading from Pro to Max or Ultra.** You also get that plan's extra guest passes, 1 on Max and 2 on Ultra, which arrive over the first few days. They require at least 31 days subscribed, payment on the web, and billing outside the EU, UK, Switzerland, Norway, Iceland, Liechtenstein, South Korea, Brazil, Israel, India and Indonesia.

**Canceling and buying again.** The 31 days start over, and the reset may be lost if your plan ends and you rebuy it.

Any reset expires unless used by December 24, 2026 at 11:59pm PT, and HIPAA-enabled organizations never receive one.